**Q: My sense is that the useful negative tests for a skill's description are the ones that look almost relevant, not random unrelated prompts. Does skill-creator agree?**

It does. The skill-creator skill in Anthropic's claude-plugins-official repository says the most valuable should-not-trigger queries, the prompts on which Claude should leave the skill unused, are near-misses. They share keywords or concepts with the skill but need something different. Its examples are adjacent domains, ambiguous phrasing that a naive keyword match would catch, and requests that touch on what the skill does in a context where another tool is more appropriate. Obviously irrelevant negatives are the thing to avoid: "Write a fibonacci function" as a negative test for a PDF skill is too easy and tests nothing.